**Web fetch in Chat (Claude Desktop on 3P)**

Web fetch in a Chat conversation in Claude Desktop on third-party (3P) runs in the app on the user's device and never inside a sandbox. Each fetch is checked against the `allowedEgressHosts` allowlist, and when no allowlist is configured, fetch is disabled. One setup changes this: if you route Web Fetch through your own MCP server, that server performs the fetch, and the allowlist does not apply.